**Q: Which `.env` variables does the Zoom plugin for Claude expect me to define for OAuth?**

The Zoom plugin lives in the partner-built directory of Anthropic's knowledge-work-plugins GitHub repository and helps plan, build and debug Zoom integrations. Its OAuth skill includes an environment variables reference that defines four standard `.env` keys:

```
ZOOM_CLIENT_ID
ZOOM_CLIENT_SECRET
ZOOM_REDIRECT_URI
ZOOM_ACCOUNT_ID
```

The first two, the client ID and the client secret, are marked as required. The other two depend on the kind of OAuth you use: `ZOOM_REDIRECT_URI` is needed for user-level OAuth, and `ZOOM_ACCOUNT_ID` is needed for Server-to-Server (S2S) OAuth. All four values come from Zoom Marketplace.